**Q: I inherited a codebase and only want an overview. No changes planned. Do I still have to go through plan mode in Claude Code?**

No. Claude Code has an explore subagent, and you can run it without being in plan mode. That option fits your case: you want a general summary of the codebase and don't intend to make changes afterward. Plan mode, in which Claude reads files and runs shell commands without editing anything, is aimed at gathering information for an implementation and ends with a plan of action. When nothing is going to be implemented, running the explore subagent on its own gets you the summary.